**We standardized `autoCompactWindow` through Claude Code managed settings, but a couple of developers pass their own value on the command line. Is there a lock key for it?**

The limit comes from a managed environment variable. On its own, the managed `autoCompactWindow` key sets a default, which developers can change with the `--autocompact` flag or the `CLAUDE_CODE_AUTO_COMPACT_WINDOW` environment variable.

To limit the choice, give `CLAUDE_CODE_AUTO_COMPACT_WINDOW` a value under the `env` key in your managed settings. That managed value also overrides the `--autocompact` flag, so it handles your command-line case. Desktop sessions and self-hosted runner sessions have their own rule for which value takes precedence, so check those separately instead of assuming the same result.